A small accounting firm's invoice-reading tool stops working one morning. The developer's lookup table lumps everything between 401 and 403 under "credentials", so he spends an hour swapping API keys, while the log line actually shows a 402 from the Claude API.

These statuses mean different things. In the Claude API, HTTP 402 carries the error type `"billing_error"`, a billing or payment problem. HTTP 403 carries `"permission_error"`, meaning the action is not allowed for this credential. Neither is retryable, and they call for different people. In the Python SDK, the `.type` property on `APIStatusError` separates them by name:

```python
try:
    msg = client.messages.create(...)
except anthropic.APIStatusError as e:
    if e.type == "billing_error":        # HTTP 402
        ...  # notify whoever handles payment
    elif e.type == "permission_error":   # HTTP 403
        ...  # check what this credential may do
```

An invalid or missing key is a third case: `"authentication_error"`, HTTP 401.